To tie a browser toolset's lifetime to the agent loop that uses it, Python code in the Claude SDK opens the toolset (a beta class) as a context manager and runs the loop inside the `with` block. In this sketch, `MyBrowser` is your driver subclass, `backend` wraps a browser automation library, and `url_policy` checks the URLs that Claude passes to `navigate`.

```python
with MyBrowser(backend, url_policy=url_policy) as browser:
    ...  # run the loop
```

The TypeScript SDK pattern is explicit: create the instance with `new MyBrowser(backend, { urlPolicy })`, and put `await browser.close()` in `finally`.